When a shared type has no assigned location during a language migration, it ends up as N local copies that are incompatible with one another. The remedy is to name one canonical owner for everything the translations import in common, including the value union, the type-dispatch helpers and repr emulation. The Claude Code Migration Kit calls that owner the home module, and its rulebook template, `templates/RULEBOOK.md`, makes the assignment part of the naming and output path rules.